Some Workload Identity Federation (WIF) management operations in the Claude Admin API are unavailable to automation even when its token has the right scope. The reason is the identity behind the credential. A workload that authenticates through federation acts as a service account, whereas a person who signs in interactively acts as a user, and the two carry different permissions. Both credentials are `org:admin` tokens, but the federated one cannot do everything that these endpoints offer.